At a tailoring shop, the alterations agent pauses to get a seamstress's go-ahead on a rush order. The app treats the pause as the end of the job and closes the conversation with the order unresolved.

Claude Managed Agents reports a pause with `session.status_idle`, and that event has more than one meaning. The deciding value is `event.stop_reason.type`. When it equals `"requires_action"`, the session is waiting on the client, and the loop has to keep reading. Any other stop reason lets the loop exit. The TypeScript check looks like this:

```typescript
const stream = await client.beta.sessions.events.stream(session.id);

loop: for await (const event of stream) {
  switch (event.type) {
    case "session.status_idle":
      if (event.stop_reason.type !== "requires_action") {
        break loop;
      }
      break;
  }
}
```

The shop's approval handling goes into further cases of the same `switch`.